**Testing a plugin made with Create with Claude**

*I've read through the skills in the plugin Claude built for me and they look fine on paper. How do I find out whether it really works?*

Give it a real request. Start a chat, or a Cowork task if you're in the Claude desktop app, and ask for the kind of thing the plugin was made to handle. Then check that Claude follows the plugin's skills. For instance, if you used **Create with Claude** to make a plugin for drafting release announcements, ask for an announcement and compare the result with what the skills say. Sign in to any bundled connectors from the plugin's page before this test.